**Q: I've run a few trials, and I want to check one thing. In Anthropic's clinical trial protocol skill, the IRB deadline is set by the IRB itself, with 5-10 days as just the typical figure, yes?**

Yes. The skill says reporting to the IRB follows that IRB's requirements, typically within 5-10 calendar days for serious adverse events (SAEs) that are both unexpected and related to the intervention. Reports go through the IRB submission portal or by email.

Three kinds of event are listed as reportable: unexpected and related SAEs, deaths, and protocol deviations involving increased risk. Separately, a summary of all SAEs goes into the annual continuing review.